**Where added project files appear on the new device**

Files that a user added to a project under **Files** are not shown there once their data has been copied to another device. In Claude Desktop on third-party (3P), version 20.3155.0 or later, the project's page shows the folder containing them instead. When the user reselects the folders of a project used from Chat after the administrator's copy, this folder belongs in the selection. It appears in the page's **Folder** row.